**Troubleshooting: mixing up Projects and Skills in the Claude apps**

In the Claude apps, a Project stores knowledge that Claude references, and a Skill (a folder of instructions, scripts and resources) defines a process that Claude executes. The two also persist differently, which explains several common points of confusion.

**"I have to supply the same reference document in every conversation."**
Upload the document to a Project and hold the conversations there. Project knowledge is available across all chats in that Project.

**"I expected my Skill's instructions to shape every chat."**
A Skill's instructions take effect when the Skill is invoked. Claude selects Skills automatically according to the request, and a Skill in use is mentioned in Claude's chain of thought as it works. If a Skill never appears, open Customize > Skills and check that it is switched on. Confirm also that Code execution and file creation is enabled under Settings > Capabilities. That toggle is absent on Team and Enterprise plans, where an organization Owner controls it in Organization settings, and Enterprise Owners need both Code execution and Skills enabled before members can use Skills.

**"My workflow needs fixed steps and reference data, and I can't tell which feature to pick."**
Use both. A Skill is able to draw on knowledge kept in a Project. A "customer call prep" skill, for instance, might pull from customer profiles that were uploaded to a Project's knowledge base, with the steps defined in the Skill and the profiles stored in the Project.